A veteran warranty specialist knows within seconds when the agent's answer is wrong, but she has never opened a code editor, and her comments currently arrive as scattered emails.

Anthropic's forward deployed engineers usually recommend building a simple review UI so subject matter experts (SMEs) like her can review output, mark errors and give plain-text feedback without touching code. According to their December 2026 playbook, an evaluation harness sits behind the UI: one command runs every test case through the agent, grades the results and reports a score, so each round of feedback can be compared with the last. An agent then turns her feedback into proposed prompt or skill changes, which an engineer reviews. Each correction she makes also becomes a new eval case, so the mistake she caught is tested in later runs.